A junior associate dislikes a clause in the other side's draft and is tempted to delete it and paste in her firm's version. Her supervisor worries about how that will land.

The dpa-review skill, from the privacy-legal plugin in Anthropic's claude-for-legal repository, sides with the supervisor. When marking up a Data Processing Agreement, it tells Claude to edit at the smallest possible granularity, because a redline (a marked-up draft) is a negotiation artifact, not a rewrite. The skill reasons that wholesale clause replacement is aggressive, forces the counterparty to re-read the whole clause, and discards the parts of their drafting that were fine. Surgical redlines strike a word, insert a phrase or restructure a subclause. They signal "we have specific asks" and are faster to read, understand and accept.